# Design Note: Limits That Sit Above a Claude Enterprise Custom Role

A custom role grants access to the members of its groups, but several controls outside the role bound what those grants can do. A role design should account for each of them.

**The organization-wide tool policy reaches Claude Code.** This policy is reviewed under Organization settings > Connectors. Once connector permissions are enabled for an organization that uses Claude Code, the policy applies there as well, and it affects all members. The effect runs one way: tool access in Claude Code can shrink but never grow. Where Claude Code is widely deployed, review the policy before enablement.

**Claude Code Managed Settings.** Connector permissions and Managed Settings compose by most-restrictive. When the two disagree about a tool in Claude Code, the stricter one holds. This differs from how roles combine with each other, where the most permissive connector grant applies.

**The Cowork approval setting.** For write-capable connector tools in Cowork, a member's ability to set "Always allow" additionally depends on the organization setting **Allow "Always allow" for connector tools**. The setting is off by default. Granting a connector at "Always allow" in a role doesn't override it.

**Organization model settings.** A role's Models tab (Organization settings > Roles, next to Connectors) chooses usable models, caps the maximum effort level per model, and sets the starting model for new conversations. When the tab is left unconfigured, a new role follows the organization: every model enabled at the organization level, any effort level, and the organization default model.